Grain's listing in the Claude marketplace illustrates the meeting capture and transcription tool with example prompts that a user could give Claude. One concerns a client: "Draft a proposal for AcmeCo using context from every call we've had with them." Another concerns user interviews: "What pain points came up most across our user interviews this month?" A third is for catching up: "Summarize the team meetings I missed this week and flag anything I should weigh in on."